Maximizing capability per token was the aim of a toolset still in development when Anthropic published its case study on ChatAndBuild. The plan was for developers to have their prompts and agent training optimized automatically across languages. ChatAndBuild, which runs a no-code AI app platform on Claude, called the planned product the Language-Optimized AI Development Suite.